A tutoring app saves money by sending easy follow-up questions to a cheaper Claude model. Its developer notices `model_binding_mismatch` on those turns and spends an afternoon diffing the message history for an accidental edit, finding none.

There is no edit to find. With preserved thinking on the Claude API, each `thinking` block has a `signature` that records the model that produced it. When a block is replayed, the API first runs a model check: can the model now reading the conversation read blocks from that producer? `model_binding_mismatch` is the result when it cannot. Downgrades, cheaper-model routes and fallbacks are the typical causes.

Because it comes from the model check, the mismatch carries no `pattern` and no header. The place to look is the code that picks a model id per turn, and the finding is best reported as reasoning lost by routing.